When an organization's Conditional Access policies demand a compliant device, a managed device or token protection, the choice of Entra ID sign-in flow in Claude Desktop on 3P with Microsoft Foundry matters. Neither the default device-code flow nor the browser flow meets such policies by itself. They are met when the OS identity broker is what issues the token, which happens with `inferenceFoundryAuthFlow` set to `broker`. That flow requires every device to fulfill the broker's platform requirements.